**Q: In the `claude agents` screen, how do I group my sessions by folder, and can I pin one?**

Both have default shortcuts. The screen that `claude agents` opens is Claude Code's agent view, and its shortcuts live in the `Agents` keybinding context, which requires Claude Code v2.1.257 or later.

Ctrl+S runs `agents:switchView`, which switches session grouping between state and directory. Ctrl+T runs `agents:togglePin`, which pins the selected session or unpins it if it's already pinned. To put pinning on another key, add an `Agents` block to `~/.claude/keybindings.json`, for example:

```json
{
  "bindings": [
    {
      "context": "Agents",
      "bindings": {
        "meta+p": "agents:togglePin"
      }
    }
  ]
}
```